The upper half of the difficulty headroom check in Claude Platform's eval health checklist applies when results already exist and the baseline scores about 95% or higher. At that level the eval cannot discriminate between systems at the top. A hillclimb, meaning repeated rounds of changes scored against the eval, will then mostly move cost or latency instead of quality. That is still a useful result, provided it is announced in advance.